**Matching an MCP server's auth to a Claude Tag option**

How a custom MCP server expects to be authenticated decides which option a Claude Tag admin picks. When Claude should act as an account that an admin logs in to once, the option is **Sign in**. A server that accepts an API key or token in a request header, with no one logging in, fits **Fixed headers**. If the server needs some other credential type, for example **OAuth 2.0 client credentials**, a custom connector holds that credential and a plugin declares the server, which is the **Plugin and credential** option.